# How to send a report with `/feedback` in Claude Code

The `/feedback` command sends Anthropic a copy of your conversation history, and that copy includes code. The `/bug` and `/share` commands submit through the same path.

1. Run `/feedback` in Claude Code.
2. In the feedback dialog, choose how much history to include. The default is the current session only. The alternative adds other sessions from the same project over the last 24 hours or the last 7 days.
3. Submit the report. Optionally, a GitHub issue is created in the public repository.

The submitted data is encrypted in transit via TLS. It is stored in Google Cloud Storage, which encrypts stored data at rest by default.

## When the report stays on your machine

Claude Code does not send the report to Anthropic if you use a third-party provider such as Amazon Bedrock or Google Cloud's Agent Platform, or if no Anthropic credentials are configured. In those cases `/feedback` writes a local archive under `~/.claude/feedback-bundles/`, with known API key and token patterns redacted before the file is written. Nothing leaves your machine until you deliver the file yourself, either by sending it to your Anthropic account representative or by attaching it to a support request.

## How to opt out

Set the `DISABLE_FEEDBACK_COMMAND` environment variable to `1`:

```bash
export DISABLE_FEEDBACK_COMMAND=1
```